Driving the user's live document with review checkpoints is what the `mcp__office__powerpoint_*` tools offer, and for that reason they take priority whenever they are available (Cowork plugin mode). Headless runs, in which no Office app is open and the deck must be delivered as a `.pptx` file, use a fallback. In Anthropic's financial-services repository that file-producing fallback is the skill named `pptx-author`.